One tool is listed for the Claude marketplace connector that supplies Vanguard's model portfolio data to Claude, and its identifier is `get_model_portfolios`. An advisor checking which tools that connector adds will find this name alone on the listing. The connector that provides `get_model_portfolios` is called Vanguard Advisor Tools.